**Keyboard, mouse, windows and state capture**

Controlling the keyboard and mouse, managing windows, and capturing the state of a window or of the user interface (UI) are three kinds of work covered by one toolset for automating Windows. An AI agent reaches these tools through an MCP server that bridges language models and the Windows OS. The Claude marketplace lists that server as Windows-MCP.